Being logged in to a site in a personal browser does not make that login visible to Claude inside the desktop app's browser. The login carries over only if the user decides to import it, and otherwise the user signs in to the site directly in the side panel. The reason is that Claude's built-in browser is kept separate from the browsers users run themselves. Claude in Chrome differs here, since it uses accounts already signed in.